The reach of `httpx2.alias_httpx()` is the whole process: every `import httpx` and `import httpcore` afterwards resolves to `httpx2` or `httpcore2`. For that reason the call is reserved for applications, and a library that depends on `anthropic` Python SDK 1.x must never add it to its import path on behalf of its users. Such a library migrates by changing its own imports to `httpx2`, the maintained fork of `httpx` that the SDK uses.

```python
# library module that uses httpx only for the SDK
import httpx2 as httpx
```